**Q: I sent `starting_at=2026-09-01T09:37:00Z` to the Claude cost report and the row came back starting at 09:00. Why didn't it keep my timestamp?**

Without a time bucket, the beta Get Cost By Dimension endpoint (`GET /v1/organizations/analytics/cost`) reports whole hours. Each row's `starting_at` is the inclusive start of the period it covers, given as an RFC 3339 UTC timestamp. When `time_bucket_width` isn't set, that value is your requested `starting_at` rounded down to the hour, which turns 09:37 into `2026-09-01T09:00:00Z`.

If you do set `time_bucket_width`, each row's `starting_at` is the start of that row's own time bucket. Label your charts from the returned `starting_at` and the exclusive `ending_at`, since they describe the period the cost covers.